**Q: Can't find the DELETE route for agents in Claude Managed Agents. Am I missing it?**

You aren't missing anything, because agents have no delete operation. An agent is the persisted, versioned object that holds the model, system prompt, tools, MCP servers and skills, and it has exactly five endpoints:

| Operation | Request |
|---|---|
| Create | `POST /v1/agents` |
| List | `GET /v1/agents` |
| Get | `GET /v1/agents/{id}` |
| Update | `POST /v1/agents/{id}` |
| Archive | `POST /v1/agents/{id}/archive` |

Updates use `POST` on the agent's own path, the same path that `GET` reads from. Archive is the only way to retire an agent, and it is permanent: the agent becomes read-only, new sessions cannot reference it, and nothing unarchives it.